Reactions, comments and reach show how social media content is performing, and a user can ask Claude to check all three. The question may be broad, spanning several channels and a range of dates, or it may be narrow and go through posts one at a time. Claude can take on either version after the user connects the Buffer plugin, which links Claude to the user's account in the Buffer social media tool.